Three friends at different companies compare their first launch of Claude in Excel. All three employers host Claude in Microsoft's cloud. Hana's add-in simply started working, Raj used his work login, and Elle faced empty fields.

All of them use Foundry direct, the path on which the Claude add-in for Microsoft 365 calls a Microsoft Foundry resource directly, and their admins set it up differently. Hana's admin pre-filled the Azure resource name and API key, so the add-in connected automatically. Raj's admin enabled keyless sign-in, so the add-in used his Microsoft work account and no key was involved. Elle's admin did neither. She enters the values that her IT team provided and selects Connect.